Hassan works across two repositories, a web frontend and its backend. The Model Context Protocol (MCP) client he maintains already reports one folder to servers, and he wants it to report both. He also considered listing the repositories by their web addresses.

MCP Roots allows several entries. Each root has a `uri`, its unique identifier, and an optional human-readable `name` for display. In the `2026-07-28` specification the `uri` MUST be a `file://` URI, which rules out web addresses:

```json
[
  {
    "uri": "file:///home/user/repos/frontend",
    "name": "Frontend Repository"
  },
  {
    "uri": "file:///home/user/repos/backend",
    "name": "Backend Repository"
  }
]
```

Hassan may omit either `name`. Roots is deprecated as of protocol version `2026-07-28`, so his client SHOULD migrate to passing these directories through tool parameters, resource URIs, or server configuration.